**Finding the `tool_use` block in Python**

A `tool_use` block is the part of a Claude API response in which Claude requests a tool call. In Python, locate it by checking the `type` of each block in `response.content`:

```python
tool_use = next(b for b in response.content if b.type == "tool_use")
```

Avoid a fixed index such as `response.content[1]`. Claude doesn't always write text before the tool use block, so the block's position is not guaranteed, and indexing into the list that way can raise an `IndexError`.